**Renaming a Claude Enterprise group through the Claude API**

Renaming an RBAC Group depends first on where the group came from. If an identity provider provisioned it, its source type is `"scim"` and the Claude API does not allow it to be modified. The rename request itself is a POST to the path that ends in the group's ID, and the beta operation is called Update RBAC Group.

```
POST /v1/organizations/rbac_groups/{rbac_group_id}
```